**New to both Go and Claude here. Could someone show me the smallest working example of uploading a text file from disk?**

Uploading goes through the Claude Files API, exposed as `client.Files` in the Anthropic Go SDK (version 1.65.0 or later, no beta header). The pattern has three steps: open the file, defer closing it, and call `Upload`.

```go
f, _ := os.Open("./upload_me.txt")
defer f.Close()

meta, err := client.Files.Upload(ctx, anthropic.FileUploadParams{
    File: anthropic.File(f, "upload_me.txt", "text/plain"),
})
```

Here `client` is your SDK client and `ctx` is your context. `anthropic.File` wraps the open file with a filename and a content type. The call returns the file's metadata in `meta` and an error in `err`, and `meta.ID` identifies the file in later message requests.